A JSON schema cached by structured outputs for up to 24 hours since last use is technical data, as is the fingerprint of cryptographic hashes and token-count estimates that cache diagnostics keeps briefly. Neither Claude API feature stores prompts or Claude's outputs. An organization with legacy zero data retention (Legacy ZDR) is allowed to use features that retain only this minimal, documented kind of data. Anthropic marks their ZDR eligibility as "Yes (qualified)".